Kenji maintains internal tools at a logistics firm and is writing the code that checks whether incoming Zoom notifications are authentic. He has the shared secret and the request in hand but can't remember how the pieces fit together.

The webhooks runbook in the Zoom plugin (Anthropic's knowledge-work-plugins repository) gives the formula:

```text
payload = "v0:" + x-zm-request-timestamp + ":" + raw_body
expected = "v0=" + HMAC_SHA256(webhook_secret, payload)
```

The payload starts with the prefix `v0:`, followed by the value of the `x-zm-request-timestamp` header, a colon and the raw request body. Kenji runs HMAC-SHA256 over that payload with his webhook secret and puts `v0=` in front of the result. The two prefixes differ: a colon inside the payload, an equals sign in the expected value. He then checks the expected value against the `x-zm-signature` header.